Getting trusted, up-to-date information straight from Microsoft's official documentation into an AI client is the job that a Claude marketplace listing assigns to one particular server. The clients it has in mind include GitHub Copilot and other AI agents. The server is the Microsoft Learn MCP Server, and this description of what it enables is the claim of its own listing at claude.com/marketplace/plugins/microsoft-learn.